# How to reference MCP resources in a Claude Code prompt

An MCP server connected to Claude Code can expose resources, pieces of content that you point to with an @ mention in much the same way as a file.

**1. See what is available.** Type `@` in the prompt. The autocomplete menu lists resources from every connected MCP server next to your files, and resource paths are fuzzy-searchable.

**2. Write the reference.** The format is `@server:protocol://resource/path`:

```text
Can you analyze @github:issue://123 and suggest a fix?
```

```text
Please review the API documentation at @docs:file://api/authentication
```

**3. Combine references when needed.** One prompt can hold several, even from different servers:

```text
Compare @postgres:schema://users with @docs:file://database/user-model
```

Claude Code fetches each mentioned resource automatically and includes it as an attachment. The content can be of any type that the server supplies, including text, JSON, and structured data. When a server supports resources, Claude Code also provides tools for listing and reading them, with no setup from you.

## Two cases that behave differently

Running `claude -p` changes the result. There a resource mention stays plain text, so nothing is attached from it.

MCP Apps UI resources are also handled apart. These are entries that have a `ui://` URI or the `text/html;profile=mcp-app` media type, and they are pages for a host application to render, not content for Claude to read. Claude Code omits them from the `@` suggestions and from the results of the resource list tool. A server whose resources are all UI resources therefore shows an empty list. Reading such a resource by its URI still works.